While investigating a problem with the self-hosted Agent Proxy for Claude Code, you can run it at the `debug` log level. That level is meant only for the time of the investigation; otherwise the proxy should stay at `info`, which is what it uses when nothing is configured. These are the two available levels, and the choice between them is made with `SELF_HOSTED_AGENT_PROXY_LOG_LEVEL`.

```bash
# Only while investigating a problem
export SELF_HOSTED_AGENT_PROXY_LOG_LEVEL=debug
```